What should come back, what should it be built from, and what else does Claude need to know to do the job? A person who answers those three questions in writing has covered the deliverable, the inputs, and the extra specifics or nuances of the task. Those are the three elements of a well-written prompt for Claude Cowork, where Claude takes a delegated task and returns finished work.